Sign-in connections, the lasting links between an app and users' Claude accounts in the Sign in with Claude beta, matter in four cases. The app stores refresh tokens for its users. A user asks whether the app is linked to their account. The app must end its access for one user, such as after a token leaks. A refresh that used to work returns an error. They are not the topic for an app that needs user details only at sign-in, or for an organization that linked the app for billing, which falls under linked customers.